`recalled_findings` is a count reported by follow-up runs of the Claude Cookbook scheduled repository reviewer, a Python agent on the Claude Agent SDK that resumes its previous session each cycle. It appears on the `RESUME-LINK` line and is the operational signal for resetting the session. When the count drops off, the session has degraded, and it is time to delete `.last_review_session` so the next run rebuilds the baseline. A gradual collapse prints no marker, so the threshold belongs in your own alerting.